**How long can my collector be down before the Claude API gives up on my telemetry destination?**

There is no fixed duration you can rely on. The threshold is configured by Anthropic and is not part of the API contract.

The rule itself is defined. The Claude API disables a telemetry destination, your registered OpenTelemetry endpoint, when deliveries to it fail for longer than that threshold with no successful delivery in between. The destination's `state.reason` then has `type` `sustained_failure`.

One exception changes the label. If the most recent failed delivery failed with an invalid address, such as a hostname that doesn't exist, the reason is `invalid_address` instead, under the same threshold. In either case the API delivers nothing while the destination is disabled, and spans produced in that time aren't delivered later.